**Most diamonds wins, fewest tokens breaks ties**

The winner of this 45-minute contest is whoever gets the most diamonds, and a tie goes to the entry that used the fewest tokens. Competitors tune four things on a Claude Managed Agent: system prompt, skills, MCP servers and model. That agent controls a local game bot through MCP. Anthropic runs the contest as the Code with Claude workshop "Agent Battle", whose materials are in the `agent-battle/` directory of `anthropics/cwc-workshops`.